An event planner named Rosalind needs to answer a question that a client's assistant left on a Claude Design design, and she prefers to keep her hands on the keyboard.

She first turns on comment mode from the "Comment" button in the artifact panel's header, because comment markers are there only while it is on. She presses Tab until she reaches the marker, then Return or Space (Enter or Space on Windows) to open the comment. Focus lands in the reply field, where she types her answer and presses Return to send it. Escape closes the comment and puts focus back on the marker. Pressing Escape again leaves comment mode. The same sequence reads and answers comments on a Claude Slides deck.